# Repository or archive: comparing the Claude API's two marketplace validation endpoints

Plugin marketplaces are where Plugins live, and the Claude API offers two endpoints for checking one. Both answer the same question: would this marketplace synchronize into claude.ai? They differ in how the marketplace reaches the check.

| | Validate Plugin Marketplace Repository | Validate Plugin Marketplace Archive |
|---|---|---|
| Method | `POST` | `POST` |
| Path | `/v1/organizations/plugin_marketplaces/validate_repository` | `/v1/organizations/plugin_marketplaces/validate_archive` |
| What is checked | A marketplace held in a public GitHub repository | A marketplace uploaded as a `.zip` of the marketplace directory |
| Connects the marketplace? | No | No |
| Stores the marketplace? | No | No |

## Where they differ

The repository endpoint examines a marketplace where it already sits, and that place must be a GitHub repository that is public. The archive endpoint works from an upload instead: the marketplace directory is packed into a `.zip` file and sent for checking.

## Where they match

Each endpoint is a check only. It tests whether synchronization into claude.ai would work, and it leaves the marketplace unconnected and unstored.

## Related object types

The Claude API's Plugin Marketplaces reference defines three object types for marketplace validation. One is named for errors and two are named for warnings:

- `PluginMarketplaceValidationPluginErrorObject`
- `PluginMarketplaceValidationPluginWarning`
- `PluginMarketplaceValidationPluginWarnings`

The last two names are distinct types and differ only by the final "s".